**Is sandbox time ever free? Someone mentioned web fetch.**

Yes. When a Claude API request includes `web_fetch_20260209` or `web_search_20260209`, or a later version of either, code execution tool calls in that request carry no additional charge. You still pay the standard input and output token costs.

This covers both code that Claude runs directly and the code execution behind dynamic filtering, where web results are filtered in the sandbox before they reach the context window. The tool version matters: the free treatment starts at the `20260209` versions. A request that includes neither tool at such a version falls under standard code execution pricing, which is based on execution time.